**Q: Just finished the welcome lesson of "AI Fluency for Creative Work." When do the actual tools start, and what's the first one?**

They start in the very next lesson. The second lesson of the Claude Academy course "AI Fluency for Creative Work" introduces the first analytical tool, the Creative Value Lens. It gives you vocabulary for what your work is for, meaning words to describe the purpose of what you make. The course builds in stages, with each stage adding a tool that you use on your own work, and the Creative Value Lens is the first of those tools for deciding whether and how to use AI in your practice.